**Q: Our nightly grader flags a few wrong answers from production. Apart from looking at them, what should we do with them?**

Turn each one into a new eval case. When the LLM judge, the second model that scores your Claude app's live answers against a rubric of written rules, marks an answer incorrect, write the expected answer for that input. Then add the case to the full suite, your complete set of eval cases. Cases from real failures keep the suite close to real use. The suite otherwise knows only the inputs you had when you built it, so live traffic shows what it misses, and each failure you add narrows that gap.